**No detaching later, so pick the right key now**

One choice around Enterprise Frontier Safeguards (EFS), a Claude Platform beta, can't be revised: the key you attach to a workspace. Your customer-owned Google Cloud Storage bucket is already encrypted with its own key, and that key is the wrong candidate. Supply a separate key for the workspace's customer-managed key, knowing that attaching it is permanent.